**Q: My script runs `claude -p` in auto mode and started exiting with code 1 after an update. What changed?**

One candidate is a change in Claude Code 2.1.337 (December 4, 2026). That release made `claude -p` runs and SDK runs end with `is_error: true` and exit code 1 when auto mode could not check an action. Auto mode runs a safety check on actions, and an action left unchecked began to count as an error for the run.

The release included an opt-out through an environment variable:

```bash
export CLAUDE_CODE_DISABLE_UNCHECKED_ACTIONS_ERROR=1
```

Setting `CLAUDE_CODE_DISABLE_UNCHECKED_ACTIONS_ERROR=1` opts out of this behavior. Leave the variable unset if you want your script to see the failure whenever auto mode could not check an action.